**`BetaManagedAgentsMCPToolConfigParams`**

`BetaManagedAgentsMCPToolConfigParams` is the configuration override for a specific MCP tool in the beta Claude Managed Agents API. The required `name` string identifies the tool to configure and must be 1-128 characters long. Two optional fields, `enabled` and `permission_policy`, each override the `default_config` setting for that tool, and each accepts null.

```
BetaManagedAgentsMCPToolConfigParams object
  name: string   (minLength: 1, maxLength: 128)
  enabled: optional boolean or null
  permission_policy: optional BetaManagedAgentsAlwaysAllowPolicy
    or BetaManagedAgentsAlwaysAskPolicy
    or BetaManagedAgentsAutoPolicy or null
```